Amara builds developer tools at a logistics company and keeps a private spreadsheet of Model Context Protocol (MCP) proposals, guessing from chat threads which ones are close to a decision. A public list already does this job. SEP-3398 (Release Cycle Updates), a Process proposal created on 2026-09-17 and accepted on 2026-10-14, makes release managers, the maintainers who coordinate each release cycle, responsible for the SEP review queue at voting.modelcontextprotocol.io/p/seps. A SEP is a formal proposal in the MCP project.

For any entry, Amara can read a link to the proposal, the sponsoring group and its representative, the named maintainer sponsor once one is assigned, the type of review requested, the readiness date, the roadmap alignment, and the target review cycle. She should treat the target cycle as a target, because a place in the queue guarantees neither review time nor inclusion in a release.